**Reading the numeric maximum video quality in Zoom's web SDK**

A value of 4 means 1080P and 3 means 720P when the Zoom Video SDK for Web reports its maximum video quality; the lower codes are 2 for 360P, 1 for 180P and 0 for 90P. This mapping appears in the video-sdk/web skill of the Zoom plugin, kept in Anthropic's knowledge-work-plugins repository. An app obtains the number by calling `getVideoMaxQuality()` on the stream from `client.getMediaStream()`.

```javascript
const maxQuality = stream.getVideoMaxQuality();
```